**An Admin who still can't link the app**

Holding the right role isn't sufficient while an OAuth app is not yet live. A person can be an Admin in the test customer (the developer's second Claude organization, used for trying the flow) and still be unable to link the app, since pre-launch linking is restricted to listed people. Approving for the test customer takes the Admin or Billing role there plus a listed Claude email address. In Linked billing, a Claude API beta, the list is the app's **Test users** list and the approver is the test user.